**Can a smart report reveal what a team thinks about politics or religion?**

You can't ask a Claude smart report a custom question about the political opinions or religious beliefs of the people it covers. Nor will the report summarize a session once Claude has identified that it involves such views; that session serves aggregate analysis alone. Both limits are permanently on in this Claude Enterprise feature for analyzing team usage, because political or religious views are listed as a restricted topic.